A weekly report for a construction-estimating product is supposed to explain how each of the agent's tool calls was judged. The developer's parser throws an exception whenever it meets a label that is missing from its switch statement.

For an audit record in Claude Managed Agents, log `event.evaluation` from the tool-use events, which gives a `type` and a `reason_code`. Client code should tolerate values of either that it does not recognize: branch on the known ones and pass the rest through unchanged. For calls the server denies under the `auto` permission policy, the known reason codes are `'high_risk'` and `'indeterminate'`. A TypeScript helper for the report:

```ts
function describe(reasonCode: string) {
  switch (reasonCode) {
    case 'high_risk': return 'High risk'
    case 'indeterminate': return 'Indeterminate'
    default: return reasonCode // unknown: pass through
  }
}
```

The `default` branch replaces the exception and keeps the raw value.